An IT coordinator at a robotics lab is listing which machines can run Claude Code. The inventory mixes Macs, Windows PCs, Linux servers and a few unusual boards, and one npm install has already ended with a missing native binary.

Claude Code ships as a prebuilt native binary, an executable built for one operating system and processor type. Binaries are published for eight platforms:

- macOS: `darwin-arm64`, `darwin-x64`
- Linux: `linux-x64`, `linux-arm64`
- Linux with musl as its C library: `linux-x64-musl`, `linux-arm64-musl`
- Windows: `win32-x64`, `win32-arm64`

Claude Code does not ship a binary for other platforms. The coordinator compares each machine with this list. For a machine outside it, an unsupported platform explains why the binary isn't found after an npm install of `@anthropic-ai/claude-code`, and there is no JavaScript fallback to run in its place.